**The `tools` argument of `worker(...)`**

The `tools` argument of `client.beta.environments.work.worker(...)` in the Anthropic Python SDK is a factory, called once per claimed session with that session's tool context, an `AgentToolContext`. The worker accepts the same tool type as `client.beta.messages.tool_runner`, so the factory can filter or extend the defaults from `beta_agent_toolset_20260401(env)`. This example drops `grep` and adds a custom tool:

```python
from anthropic.lib.tools import beta_async_tool
from anthropic.lib.tools.agent_toolset import AgentToolContext, beta_agent_toolset_20260401

@beta_async_tool
async def fetch_url(url: str) -> str: ...

def tools(env: AgentToolContext):
    # drop grep, add a custom tool
    return [t for t in beta_agent_toolset_20260401(env) if t.name != "grep"] + [fetch_url]

client.beta.environments.work.worker(..., tools=tools)
```